**Q: We've rolled out a chat assistant, and people use it for emails and some research. Is that typical? What do the firms ahead of us do differently?**

It is the usual starting point. According to Anthropic's guide "The AI Investment Firm", most firms begin by giving employees a chat assistant that they can use for drafting emails or doing research. The firms that climb the guide's maturity ladder do two further things: they connect Claude to the systems their teams use, and they trust it with more complex work. Employees build fluency along the way, going from using Claude on single tasks to running several workflows in parallel. At the higher levels, departments rebuild workflows as plugins or managed agents tied to a KPI (key performance indicator).